**Connectors in Claude: purpose and kinds**

Most teams arrive at Claude with a working set of tools and data sources already in place. Connectors are the Claude feature that links Claude to those existing tools and data sources. When someone asks how to get Claude connected to what their team uses today, "connectors" is the name of the feature they are describing.

Anthropic's Claude Help Center gives the feature its own collection, titled Connectors. It treats connectors as coming in two kinds: pre-built connectors and custom connectors. Each kind has a separate group of articles, and a third group, called General, holds guidance on connectors overall.

The collection has 17 articles, divided as follows:

| Group | Articles |
|---|---|
| General | 8 |
| Pre-Built Connectors | 8 |
| Custom Connectors | 1 |

The three groups do not describe three kinds of connector. Only Pre-Built Connectors and Custom Connectors name a kind, while General is the heading for the broader guidance that sits alongside them. A reader studying the feature therefore has one purpose to remember, which is connecting Claude to a team's current tools and data, and two kinds to tell apart, pre-built and custom.